**Worked example: reading a Claude Code safety event**

An administrator finds this record among Claude Code's OpenTelemetry logs:

```json
{
  "event.name": "safety_event",
  "category": "managed_policy",
  "decision": "reject",
  "decision_source": "config",
  "reason_code": "rule:policySettings",
  "rule_source": "policySettings",
  "tool_class": "bash",
  "tool_name": "Bash",
  "tool_source": "builtin",
  "permission_mode": "default",
  "tool_use_id": "toolu_01ABC123...",
  "sandbox_violation_count": "0",
  "sandbox_enabled": "false"
}
```

*Where it came from.* `claude_code.safety_event` belongs to v2.1.307 through v2.1.311. On those versions, a session quits sending it at its next feature-flag refresh, but a session that fetches no feature flags, as on Amazon Bedrock, Google Cloud's Agent Platform or Microsoft Foundry, can keep emitting it.

*What happened.* The combination of `category` `"managed_policy"`, `decision` `"reject"`, `decision_source` `"config"` and `rule_source` `"policySettings"` means a deny rule in managed settings refused a Bash command. The other `decision` values are `"accept"` and `"sent_back"`, the latter for a hook that blocked a result or turn end. Other `reason_code` values include `"mode:dontAsk"`, `"hook:PreToolUse"` and `"classifier:auto-mode"`.

*The sandbox fields.* `sandbox_enabled` is `"false"`, so sandboxing was off for the session. `sandbox_violation_count` is a string between `"0"` and `"20"`. It counts distinct connections or requests from the command that the sandbox's network proxy refused, for a sandboxed command that finished in the foreground.

*What is not here.* The event's own attributes never include the command, file paths, host names, or MCP names, although standard attributes such as `workspace.host_paths` and the repository attributes can ride along on the record. To learn the command, the administrator looks up the `claude_code.tool_decision` event sharing this `tool_use_id` and reads `tool_parameters`, which requires `OTEL_LOG_TOOL_DETAILS=1`.